Checking whether a financial model's balance sheet balances is one of the integrity checks available in the Claude marketplace's Earnings Reviewer plugin. It comes as part of a spreadsheet audit that looks at formula accuracy, errors and common mistakes. An analyst can point the audit at the whole model, where those integrity checks are included, or narrow it to one sheet or a selected range. The skill that performs this audit is audit-xls.